A business analyst breaking usage out by tag sees a label starting with "anthropic:unknown" where he expected a familiar value, and he wonders whether the export is corrupted. The label is a defined output of the Claude API's Get Token Usage By Dimension endpoint (`GET /v1/organizations/analytics/usage`). Its `group.tags` field lists each row's value for every tag in `group_by[]`, arranged by namespace. Under the `claude_apps` namespace, a value that isn't one of the key's values shows as `anthropic:unknown:<id>`, where `<id>` is the value's ID. If the value has no ID, it shows as `anthropic:unknown`. These labels can be filtered on, so he can isolate that usage and examine it separately.

To call the endpoint, which is in beta, he uses an API key with the `read:analytics` scope or an Admin API key. Organizations with HIPAA readiness enabled get a 400 error instead.